A forgotten script or a rarely touched service can keep calling a deprecated Claude model, one that works for now but is no longer recommended and is headed for retirement. To locate such callers, a developer needs API usage split two ways, by API key and by model. Claude Console provides that split as a downloadable CSV. It comes from clicking **Export** on the Usage page, found at https://platform.claude.com/spending/api-usage. Reading the file shows where older models remain in use, which helps rank the updates to complete ahead of each retirement date.